Halfway through an overnight comparison run, the test rig for a chess-lesson annotator stops producing rows. The lower reasoning depths finished cleanly, but every request at the deepest setting came back as an HTTP 400. The developer had copied the list of levels from a general table and assumed all of them would work.

On the Claude API, the accepted values of `output_config.effort` depend on more than the model. They also depend on the `thinking` setting that the request sends, and some `thinking` settings reject the top effort levels with a 400 error. Before an effort sweep (a comparison of cost and quality across levels), he should look at what `thinking` configuration his code really sends, check which effort levels the target model accepts in combination with it, and put only those levels in the sweep.